# Memo to the Go and Java teams joining the agent project

You will be writing clients for Claude Managed Agents, which is in beta under the header `managed-agents-2026-04-01`. Your first job is handling custom tools, the tools that our systems run when the agent asks.

**Decide by permission.** Each `agent.custom_tool_use` event carries the tool's name, its input, and a permission outcome. The field is `evaluated_permission`, spelled `EvaluatedPermission` in Go and C# and `evaluatedPermission` in Java and PHP. For `allow`, run the tool and send `user.custom_tool_result` straight away. For `ask`, send `user.tool_confirmation` first and execute only after approval. When a call is denied, send no result, because the server supplies the answer.

**Link the result to the call.** Copy the call event's ID into `custom_tool_use_id`. Go and C# name it `CustomToolUseID`, Java `customToolUseId`, and PHP `customToolUseID`, so watch the last letter when reading Java and PHP side by side. The output is a list of content blocks. The existing Python client builds the event like this, where `call_tool` is our own function:

```python
{
    "type": "user.custom_tool_result",
    "custom_tool_use_id": event.id,
    "content": [{"type": "text", "text": call_tool(event.name, event.input)}],
}
```

**Test for a queued event correctly.** Events in a session's history have a `processed_at` timestamp, called `ProcessedAt` in Go and C# and `processedAt` in Java and PHP. It stays unset while an event you sent waits behind earlier ones, and "unset" looks different per language:

| Language | Unset value |
| --- | --- |
| Go | `time.Time{}` |
| Java | `Optional.empty()` |
| Python, Rust | `None` |
| Ruby | `nil` |
| Otherwise | `null` |

A `None` check ported from Python therefore becomes a comparison with `time.Time{}` in Go and with `Optional.empty()` in Java.